A freelance developer named Tobias has inherited a client's old PHP booking system. Before he renames a function, he wants Claude Code to jump to where it is defined and list every place that calls it.

The php-lsp plugin from Anthropic's `claude-plugins-official` repository covers this. It connects Claude Code to Intelephense, a PHP language server. Claude Code can then use four capabilities in PHP files: go-to-definition, find references, hover information, and diagnostics. The first two match what Tobias needs for the rename.

Two conditions have to hold. The php-lsp plugin must be enabled, and the `intelephense` command must be on his `PATH`. Enabling the plugin is therefore only half of the setup. Tobias can install the server globally with `npm install -g intelephense` and then confirm that `intelephense` is on his `PATH`.